Before replacing `claude-mythos-5-1` with its successor, an engineer needs a list of the differences between the two versions. Anthropic publishes one, but under the Fable family: the guidance for upgrading Claude Mythos 5.1 sits inside the migration guide for Claude Fable 5.2. The destination of that upgrade is Claude Mythos 5.2, now the current Mythos model, while the verification-only 5.1 release is the older of the pair.